Chidi, a student building a capstone project, has compacted and restarted Claude Code, yet memory use remains high. He has no profiling experience and would prefer to report the problem. His plan is to zip up everything the memory capture generated and post it.

The place to report is a GitHub issue at https://github.com/anthropics/claude-code/issues, and only one file belongs there. Claude Code's `/heapdump` command writes two, and Chidi attaches this one alone:

```
<session-id>-diagnostics.json
```

It carries the statistics behind the summary that `/heapdump` prints in the conversation, and it contains no conversation content or credentials. The other file, ending in `.heapsnapshot`, stays off the issue. It includes names from his data, such as file names, and with `--with-text` or on versions before v2.1.359 it holds his full conversation and credentials too.